**Q: Can I hand my Pydantic class straight to Claude as the tool, or is there some other format?**

The Claude Cookbook Pydantic tool use recipe (April 12, 2024, Python SDK) does not pass the class. It defines each client-side tool, one that your own code runs, as a dictionary with `name`, `description` and `input_schema`. The schema is an object with `type`, `properties` and `required`. The dictionary goes in a `tools` list that is passed to the Claude API, and the Pydantic models validate Claude's input afterward. Here is a shortened version with one property, where `client` is `Anthropic()` and `MODEL_NAME` is `"claude-opus-5-5"`:

```python
tools = [
    {
        "name": "save_note",
        "description": "A tool that saves a note with the author and metadata.",
        "input_schema": {
            "type": "object",
            "properties": {
                "note": {"type": "string", "description": "The content of the note to be saved."},
            },
            "required": ["note"],
        },
    }
]

messages = [{"role": "user", "content": user_message}]
message = client.messages.create(
    model=MODEL_NAME, max_tokens=4096, tools=tools, messages=messages
)
```